A serializer in a car-rental support bot follows a common convention: skip anything that has no content. While reviewing the move to Claude Fable 5.2, a developer notices that the rule also removes `thinking` blocks with nothing in them, and asks whether that is harmless.

The rule needs an exception. A `thinking` block is the part of a response that holds the model's reasoning, and adaptive thinking is always on for Claude Fable 5.2. Every `thinking` block should be passed back to the Messages API unchanged on every turn, and that includes the empty ones.

The developer changes the serializer so that it stores each assistant turn from `claude-fable-5-2` exactly as received, with no filtering or editing of `thinking` blocks. The same instruction holds for Claude Mythos 5.2.